If the goal is to write a custom Model Context Protocol (MCP) client, the place to start is the protocol's own guide, found at https://modelcontextprotocol.io/docs/develop/build-client. If the goal is simply to connect Claude to existing MCP servers, Claude Platform already has a feature for that job, and a developer can use it instead of building a client. That feature is the MCP connector.